Victor heads IT strategy at a telecom company and has a budget to support agents across the business. His instinct is to design one complete foundation for every future need before any agent is built.

Anthropic's article "Don't let infrastructure slow down your agent build" (December 14, 2026) advises a different order. It recommends prioritizing value over building a holistic system that covers all use cases.

The article gives an example from a recent engagement, in which a customer asked Anthropic for help with agent platform infrastructure. Anthropic and the customer agreed to pick a few real agent use cases first, and to use those to decide and validate the platform work.

Victor can follow the same sequence. He selects a few real use cases, lets their needs determine which platform pieces to build, and checks those pieces against the same use cases.